The major version of the `anthropic` Python SDK determines which Claude API version its requests carry:

| SDK line | API version sent |
|---|---|
| 1.x | `2023-06-01` |
| 2.x | `2026-10-21` |

An upgrade from 0.x that stops at 1.x ends on `2023-06-01`. Going on to 2.x is handled as a separate upgrade, an API version migration, because the API version that the SDK sends changes at that point.